**Replacing copy and paste in Claude Code sessions**

Suppose you keep pasting ticket descriptions from an issue tracker, or numbers from a monitoring dashboard, into Claude Code. That habit shows that Claude needs the system itself and not excerpts of it. The fix is to connect a Model Context Protocol (MCP) server for that tool. After the connection is made, Claude both reads the system and takes actions in it.